`kid`, the key ID in a JWT header, is mandatory for tokens exchanged through Workload Identity Federation on Claude Platform. Its value has to match one of the keys in the issuer's JSON Web Key Set (JWKS). Anthropic enforces this when it verifies the incoming JWT at exchange time, and it rejects any token whose header has no `kid` at all. Check that your identity provider includes it in the tokens it issues.